**Are live agent previews limited to Anthropic's own API?**

*I had it in my head that streaming previews for Claude Managed Agents only work against the first-party Claude API. Our stack is split between AWS and Google Cloud. Are we out of luck?*

You're covered on both. Event deltas, which let a client render an agent's response text while the model is still generating it, are offered through Managed Agents on four platforms:

- Claude API
- Amazon Bedrock
- Claude Platform on AWS
- Claude Models on Google Cloud (Anthropic managed)

The status is beta on all four, and it is beta on every model. The feature requires the `managed-agents-2026-04-01` beta header, and previews are opt-in for each stream connection through the `event_deltas[]` query parameter.